**Short glossary: the vocabulary of remote MCP on Claude Platform**

**MCP protocol.** The protocol through which MCP servers provide access to services and tools.

**Remote MCP server.** A server that provides remote access to services and tools through the MCP protocol. Several companies have deployed servers of this kind, and developers building on the Claude API can connect to them. The purpose of such a server is reach: it expands the capabilities available to developers and to the end users of their applications.

**MCP connector API.** Anthropic's API for connecting Claude to remote MCP servers. When a developer wants Claude to use a server that another company has deployed, the Anthropic MCP connector API is the feature that makes the connection.

**Trusted server.** The only kind of remote MCP server that a user should connect to. The connector makes a connection possible, but whether a particular third-party server deserves that connection is a judgment the user makes beforehand.

**Remote MCP tool.** A tool that becomes available to Claude after a remote MCP server has been connected.

**Triggering behavior.** The way Claude comes to use one of its available tools. Remote MCP tools have no separate rules here. After the connection is made, they follow the same triggering behavior as any other tool.

These terms fit together in one sentence: a company deploys a *remote MCP server*, a developer who trusts that server connects Claude to it through the *MCP connector API*, and the resulting *remote MCP tools* are triggered like every other tool in the application.